No beta opt-in stands between a developer and showing Claude what a good tool call looks like. With the Claude API, samples can illustrate the format a value should take, the layout of a nested input, or the cases in which an optional parameter is included. They sit in the ordinary tool definition within `tools`, so the request needs neither a beta header nor a beta SDK namespace. The field that carries them is `input_examples`, for instance `"input_examples": [{"location": "San Francisco, CA", "unit": "fahrenheit"}]`.